**Follow-up questions for a wedding seating helper**

After Claude queries a guest list and a venue layout and proposes tables, the planner types a second message: "Now move the cousins nearer the band." The developer had expected to handle this by having Claude write a recap of its logic at the end of every reply, then pasting that recap into the next prompt.

A Claude agent that thinks across tool calls can keep its reasoning from one turn to the next, so the reasoning from the first seating pass can carry into the follow-up. Anthropic's example "Build an agent that thinks across tool calls" shows this with a small inventory agent, and the seating helper has the same shape: tools, reasoning between calls, and several turns. One requirement applies when adaptive thinking is combined with tool calls. The application has to pass thinking blocks, which hold the readable reasoning, back correctly.